**A conversation at the whiteboard: cheap execution, stronger planning**

**Mara:** Our refactoring agent runs on `claude-haiku-5-5`. I'd like stronger planning without moving all the generation to a bigger model.

**Devin:** The Claude API has a beta server-side tool for that, the advisor tool. Your faster, lower-cost model stays on as the executor. A higher-intelligence model, the advisor, gives it strategic guidance mid-generation.

**Mara:** Who ends up producing the tokens?

**Devin:** Mostly the executor. The advisor is consulted for planning. I'd define it like this:

```json
{
  "type": "advisor_20260301",
  "name": "advisor",
  "model": "claude-opus-5-5",
  "max_tokens": 2000,
  "caching": {"type": "ephemeral", "ttl": "5m"}
}
```

**Mara:** Could I swap the roles, with `claude-opus-5-5` executing and `claude-haiku-5-5` advising?

**Devin:** No. The advisor must be at least as capable as the executor, and an invalid pair comes back as `400 invalid_request_error`.

**Mara:** That `max_tokens` caps the advisor's output per call. Does the advisor get any signal about it?

**Devin:** It does. The server puts a remaining-tokens budget block into the advisor's prompt, so the advisor shapes its output toward the cap.

**Mara:** These conversations run long, so the advisor may be called many times. What does `caching` do there?

**Devin:** It applies to the advisor's own prompt. Each advisor call writes a cache entry at the TTL, the time to live, which is five minutes in this definition. Later calls in the conversation read the stable prefix from that cache.